Something is missing from the timeline of a bike-shop repair assistant. It shows the work done at Anthropic, but nothing for the parts-lookup function that runs in the shop's own app, and nothing grouping the calls together.

The app uses the Messages tool runner, the Anthropic SDK helper that runs your tools and returns their results to Claude. In a complete OpenTelemetry trace, each of its requests appears as a pair of spans (steps) named `anthropic.messages.create`: a client span from the SDK, holding a server span from the Claude API.

Three kinds of span originate in the SDK:

- `anthropic.messages.tool_runner`
- `anthropic.custom_tool_use`
- the client span of each request

API tracing alone doesn't produce them. The developer has to set up SDK tracing, and with both in place a request's SDK and API spans share one trace.